Mei runs a text adventure game on the Claude API and already holds a summary of the campaign so far. Ten turns later it is stale, and she wants to refresh it without resending the whole history.

`_update_session_memory` in the Claude Cookbook recipe "Session memory compaction" (Anthropic Python SDK, with `MODEL` set to `claude-sonnet-4-6`) fits. It sends only the messages added since the last summary, then one user message holding the summarizing instructions (`SESSION_MEMORY_PROMPT`), the existing summary, called session memory, and a request for the whole thing back:

```python
compaction_update_messages = [{
    "role": "user",
    "content": SESSION_MEMORY_PROMPT
    + f"""There is an existing session memory: {self.session_memory}. Return the entire session memory with updates to reflect new messages.""",
}]
response = client.messages.create(
    model=MODEL,
    max_tokens=5000,
    system=self.system_message,
    messages=new_messages + compaction_update_messages,
)
```

This call does not use prompt caching. To cache, Mei would replace `new_messages` with `add_cache_control(self.messages)`, the recipe's helper that places `cache_control` on the last user message.